A contractor whose project was canceled tried to sign in to Claude for Government last month and was turned away. The agency's tenant administrator sees the contractor among the refused attempts on the Identity and access page and wants to tidy up. She also wonders whether deleting the record will keep the contractor out for good.

The list she is reading is **Rejected sign-ins**, which records who tried to sign in, was refused, and when. Clicking **Clear** on an entry deletes that one record, and **Clear all** removes every entry in the list.

Neither button blocks anyone. Clearing removes only the record of the attempt. If the contractor tries again and is refused again, a fresh entry appears in **Rejected sign-ins**.